**`thinking` and `redacted_thinking`: filter them or delegate**

`thinking` and `redacted_thinking` blocks in turns placed after a `compaction` block (the summary from the Claude API's beta threshold compaction) can be handled by either side of the request. Application code can strip both block types from the assistant turn before sending. Alternatively, the request can set `prefix_mismatch_behavior` to `"drop_block"` in the thinking block binding settings and include the `thinking-binding-controls-2026-08-01` beta header, so that the API drops them. For Claude Sonnet 5.5 and Claude Haiku 5.5, the second route requires `thinking: {"type": "adaptive"}`.